**Five vault fields that API responses omit**

`client_secret`, `secret_value`, `token`, `refresh_token` and `access_token` are the secret fields that you supply when storing a credential in a Claude Managed Agents vault, the credential store that Anthropic manages for you. All five are write-only. They accept a value from you, and no API response ever includes that value, so the API offers no way to retrieve a stored secret.